Customers of a home-brewing supply store stop getting answers from its recipe-scaling agent. The on-call developer traces the failed turns to the store's model gateway, which refuses requests that contain a thinking-related field it doesn't recognize.

That field, `thinking.block_binding`, and the `thinking-binding-controls-2026-08-01` beta come from `inference.thinking_binding` (`CMA_INFERENCE__THINKING_BINDING`) on the store's self-hosted Claude Managed Agents server. When an inference provider or model gateway refuses either one and turns fail as a result, the remedy is to set `inference.thinking_binding` to `false` in the settings file and restart the server.

A refusal by itself doesn't always call for the change. For some refusals, the server resends the call with the field and the beta removed, and the turn doesn't fail. Switching the setting off has a cost as well: models that omit thinking text by default then lose their earlier reasoning, with no error to signal it.